With hundreds of agreements still unread, a deal lead fears that a serious problem found early will sit unreported until the whole folder is finished. The diligence-issue-extraction skill in Anthropic's claude-for-legal corporate-legal plugin addresses large data-room categories, giving 300 contracts as its example. It tells Claude to process the documents in batches, update the running issues list after each batch, and flag anything 🔴 immediately. In a red/yellow/green house scheme, red marks a finding that affects deal value or structure, such as a change of control requiring a major customer's consent. The instruction is not to wait for the full category before surfacing a deal-affecting issue, so a red finding in an early batch is raised when that batch is processed.